Runners using a training-plan app should see Claude's plan appear live, and the app must also file the complete plan in their calendar afterward. The developer began with `client.messages.create(..., stream=True)` in the Anthropic Python SDK and can find neither a simple feed of words nor a finished message in what it returns.

That low-level form supplies the raw event iterator and nothing else. Both conveniences belong to the stream returned by the `client.messages.stream()` helper: `text_stream` yields the text in pieces, and `get_final_message()` gives the accumulated message.

```python
with client.messages.stream(
    model="claude-opus-5-6",
    max_tokens=64000,
    messages=[{"role": "user", "content": "Plan eight weeks of 10K training"}]
) as stream:
    for text in stream.text_stream:
        print(text, end="", flush=True)
    message = stream.get_final_message()
```

The helper can offer these because it accumulates state as events come in. One request now covers the live display and the saved plan.